Hired to lower the running cost of a language-exchange app's conversation partner, a consultant spends the morning counting characters in the system prompt and guessing how often the prompt cache is hit. The app is built on the Claude API, and he has not yet spoken to its backend engineer.

One question should come before any ranking on estimates: does the application already log `response.usage` for each request? If so, a representative day of those records turns the cache hit rate, the input/output split and thinking-token spend into measurements, at zero API cost. The answer also fixes the unit for each lever's savings ceiling. App-side `usage` logs allow a ceiling to be quoted as a percentage of the current bill, whereas a pure code read with no reported bill total allows only relative buckets such as "largest / medium / small". If nothing is logged, he continues from the code estimate.